**My Claude Code plugin is really just one skill. Do I need to create a `skills/` folder for a single file?**

Not since Claude Code 2.1.142, released May 14, 2026. That version began surfacing a plugin as a skill when two conditions were both true: the plugin had a `SKILL.md` file at its root level, and it had no `skills/` subdirectory. For a one-skill plugin, you can place `SKILL.md` in the plugin's top folder and skip the extra directory. Keep the second condition in mind, because the change was described only for plugins that don't contain a `skills/` subdirectory.